**Who handles `path not read` and `Plugin not loaded: its manifest ... was not read`**

These two Claude Code messages concern a plugin's files. `path not read` means an MCP or LSP server file was skipped because of its path. `Plugin not loaded: its manifest ... was not read` means Claude Code couldn't confirm that `.claude-plugin/plugin.json` is inside the plugin, and loaded nothing from it. If you installed the plugin and are not its maintainer, send the message to the plugin's author. One case has its own step: when the manifest message ends with `EACCES`, restore your execute permission on the directories leading to the manifest.